# Worked example: catching and correcting an incomplete Claude Tag answer

Dana mentions Claude Tag in a Slack thread: "`@Claude` how many people reported the login bug this month?" Claude answers with a single number and no hedging.

**Step 1: treat certainty as no guarantee.** Claude Tag can be wrong while sounding sure. In Slack, the most common wrong answer is an incomplete one: Claude queried one source or one date range and presented the result as the full picture.

**Step 2: check before sharing.** Dana opens the source links that Claude posted and sees that they all point to one channel. She asks, "which channels did you search?" For a query-based answer, "show me the query you ran" does the same job. Claude names only the support channel, and Dana knows that reports also arrived in the mobile team's channel.

**Step 3: resist editing the question.** Her first idea is to edit the original message to mention both channels. Claude has already read the original, though. An edit reaches it as a new update in the thread, which it may or may not act on, and the edit never undoes work already in progress. Deleting a reply is no better, because that deletion doesn't reach Claude at all.

**Step 4: correct it in a new reply.** Dana counts the missing reports and writes in the same thread that the answer was wrong, giving the right total. A correction there also steers Claude's next attempt.

**Step 5: change the next request.** For numbers and facts that matter, Dana now adds "include the source for every figure" or "show me the query" to the request itself.